A fleet maintenance app calls Claude through Amazon Bedrock's bedrock-runtime, and all of its requests use the Converse API. With 150 functions for vehicles, parts and work orders, the developer wants Claude to load only the relevant ones per request.

Claude Platform's tool search tool does this, with one condition on that route: on bedrock-runtime it is available through the InvokeModel API, not the Converse API. The requests that rely on it have to move to InvokeModel.

Tool search is stable on the Claude API, Amazon Bedrock, Claude Platform on AWS, Claude Models on Google Cloud (both Anthropic managed and Google managed), and Microsoft Foundry. It works with Claude 4.5 and later models. The developer includes `tool_search_tool_regex_20251119` or `tool_search_tool_bm25_20251119` in `tools` and sets `defer_loading: true` on the functions that should stay out of context until Claude finds them.